# Troubleshooting: Claude Code behind a proxy or gateway

A proxy or LLM gateway sits between Claude Code and the model provider. It can interfere with Claude Code's fast mode availability check, and it may take over authentication.

### The fast mode check fails on a restricted network

**Cause:** Claude Code checks whether fast mode is available with a direct request to `api.anthropic.com`, and the network blocks that request.

**Fix:** Set `CLAUDE_CODE_SKIP_FAST_MODE_NETWORK_ERRORS=1`. A failed check then counts as available. A "disabled by your organization" response is still honored.

### The proxy intercepts the check and doesn't refuse it

**Cause:** The check's request is caught by the proxy.

**Fix:** Set `CLAUDE_CODE_SKIP_FAST_MODE_ORG_CHECK=1`, which skips the client-side availability check.

### Claude Code authenticates to a cloud although the gateway does that job

**Fix:** Set the variable that matches the platform.

- Claude Platform on AWS, with a gateway that signs requests itself: `CLAUDE_CODE_SKIP_ANTHROPIC_AWS_AUTH` skips client-side authentication.
- Claude Models on Google Cloud (Anthropic managed), with a gateway that attaches the credentials itself: `CLAUDE_CODE_SKIP_ANTHROPIC_GOOGLE_CLOUD_AUTH` skips Google Cloud authentication.
- Amazon Bedrock, for example through an LLM gateway: `CLAUDE_CODE_SKIP_BEDROCK_AUTH` skips AWS authentication.
- Microsoft Foundry, with a proxy or gateway that injects its own `Authorization` header: `CLAUDE_CODE_SKIP_FOUNDRY_AUTH` skips Azure authentication. Requests leave without an Azure credential, and an `Authorization` header that you supply, for example through `ANTHROPIC_CUSTOM_HEADERS`, is preserved.

### `CLAUDE_CODE_SKIP_FOUNDRY_AUTH` has no effect

**Cause:** Claude Code ignores the variable whenever `ANTHROPIC_FOUNDRY_API_KEY` or `ANTHROPIC_FOUNDRY_AUTH_TOKEN` is set.

**Fix:** Look for both variables in your shell and in the `env` block of your settings files, remove them, and launch `claude` again.